**My wifi dropped just as I launched Claude Code, and now none of my claude.ai connectors are listed. Do I need to log in again, or will they come back by themselves?**

They may come back without any action from you. When a temporary network problem stops the connector list from loading at the start of a session, Claude Code retries the fetch in the background, up to three times. As soon as one retry succeeds, the connectors (the MCP servers you added in claude.ai) appear in `/mcp`.

If they still haven't shown up after that, restart Claude Code. A restart fetches the connector list again.